**Q: Monitoring and audits have to follow ICH GCP under the NIH/FDA template in Anthropic's clinical-trial-protocol skill, correct?**

Correct. Section 10.1.8, Quality Assurance and Quality Control, of the template in the anthropics/healthcare GitHub repository states: "Regular monitoring and an independent audit, if conducted, must be performed according to ICH GCP." ICH GCP stands for International Conference on Harmonisation Good Clinical Practice. The sentence carries the condition "if conducted" after the independent audit. The template then refers readers to Section 10.1.7, Clinical Monitoring, where the protocol says whether independent audits will take place.